Run `ant beta:sessions list --status running` repeatedly before a self-hosted Claude Managed Agents upgrade, in a second terminal that points to your server, after clients have stopped sending messages:

```bash
ant beta:sessions list --status running
```

Continue until no session is running, and interrupt the agent if a session doesn't finish. Workers outside the sandbox chart (Kubernetes) or outside the stack (Docker Compose) need each of their sessions stopped gracefully. Send those requests to your server, not to `api.anthropic.com`, and wait until no work item is `stopping`.